A platform engineer at a news publisher is writing internal tooling to manage the company's Claude organization on AWS. Before designing the screens, she needs to know which administrative tasks can be automated over HTTP.

Claude Platform on AWS exposes only four groups of Admin API routes, the organization-level endpoints:

- Workspaces, under `/v1/organizations/workspaces`
- External keys, under `/v1/organizations/external_keys`
- Telemetry destinations, under `/v1/organizations/telemetry_destinations`
- The Usage and Cost Analytics API, at `/v1/organizations/analytics/usage` and `/v1/organizations/analytics/cost`

Any other Admin API route is unavailable on this platform. She scopes her tool to those four areas and grants the matching AWS IAM actions, such as `CreateWorkspace`, `RegisterKey`, `CreateAccountTelemetryDestination` and `ListAccountCost`, each with the `aws-external-anthropic:` prefix.